# Worked Example: Enriching a Dataset with Web Search in a Claude API Batch

A developer has a table of Python standard library topics and wants Claude to add a short description to each row using web search. Enriching a dataset with information from the web is a common batch workload for server tools, the tools that the Claude API executes itself. Checking a large set of documents against current sources and running analysis code over many files are two others. Every server tool supports batch processing.

**Step 1: limit the domains.** Each batch request carries this tool definition:

```json
{
  "type": "web_search_20250305",
  "name": "web_search",
  "allowed_domains": ["docs.python.org"]
}
```

Because `docs.python.org` is a specific subdomain, results come from it alone, not from `python.org` or sibling subdomains. Listing `python.org` would have included all of its subdomains. The entry has no `https://` prefix, as domain filters require. Having chosen `allowed_domains`, the developer cannot also put `blocked_domains` in the same request.

**Step 2: let the loop run.** The API executes tool calls in a server-side agentic loop. In a batch, that loop works as it does for a synchronous request, except that the per-turn iteration limit is higher.

**Step 3: inspect stop reasons.** Suppose one row's response ends with `stop_reason: "pause_turn"` because the loop hit the limit. The developer continues that turn by submitting a follow-up request that includes the returned content.

**Step 4: handle Resumable Messages if enabled.** When the request has turned on Resumable Messages, a beta feature, the paused result is continued in a later batch. That later request sends the result's resumption token together with the paused content.